# Five mistaken beliefs about EFS buckets, corrected

Each belief below concerns customer-owned Amazon S3 storage under Enterprise Frontier Safeguards (EFS), a beta feature of Claude Platform in which a workspace's Sealed Safety Data goes to a bucket you own.

**"The new bucket has objects in it, so the migration is over."**
It may not be. A bucket change takes time to apply, and fresh Sealed Safety Data can land in the old bucket for a while after the new one starts filling. Dropping the old bucket or Anthropic's access too soon can cost you new data.

**"A clean swap starts by unhooking the old bucket."**
Doing that can route new Sealed Safety Data to Anthropic-managed storage. Once the new bucket is created and connected, choose it straight from **Sealed Safety Data storage** in the Claude Console, in every workspace still on the old one.

**"Cutting off Anthropic's access wipes the bucket."**
Nothing is cleared. Sealed Safety Data stays until you delete it, and existing Transcripts and Safety Cases stay until the bucket's lifecycle rules expire them.

**"Redeploying brings removed IAM roles back into service."**
That holds for Terraform, where a later apply recreates the roles. Deploying the CloudFormation template a second time doesn't return Anthropic's access, so CloudFormation users contact their Anthropic account team before choosing that bucket again.

**"The Console would block a save to a bucket Anthropic can't write to."**
On Claude Platform on AWS, or when the roles have fixed names, a **Draining** bucket (one that workspaces formerly used) gets no check before the save, so the save can go through regardless. Leave such a bucket unselected until its roles exist again.